**Questions and answers: data handling under Enterprise Frontier Safeguards**

Enterprise Frontier Safeguards (EFS) is Anthropic's misuse-detection offering for businesses. These answers cover the three guarantees that Anthropic attaches to it, along with storage costs.

*Who keeps the inputs and outputs?*
The customer does. Under the zero data retention guarantee, a business brings its own storage, and neither Anthropic nor the cloud provider keeps a copy after delivery. Inputs and outputs are deleted promptly after they are written to the customer's storage.

*Who controls access and encryption?*
Access policies and audit logging are configured by the customer, which also encrypts safety data with its own keys.

*Can staff at Anthropic or the cloud provider read the data?*
No. The guarantee is called "No operator human review": personnel at neither company access a customer's inputs and outputs. Only automated safety monitoring, the system that looks for patterns of misuse across many requests, can access that data.

*Is the data used for training?*
Anthropic's wording is "We never train on your data." Inputs and outputs serve automated safety monitoring alone and are never used to train a model or a classifier.

*Which storage services qualify?*
Amazon S3 or Google Cloud Storage, in the customer's own account. The choice depends on where the customer uses Claude.

*Who charges for the storage?*
The cloud provider bills it as usual. Charges include reads, writes and key operations, along with any network transfer that applies.